The patent clause of the Anthropic Terraform project's Individual Contributor License Agreement (CLA) v2.2, section 3, includes a termination rule. It applies if any entity institutes patent litigation against the contributor or any other entity, including a cross-claim or counterclaim, alleging that the contribution, or the Work contributed to, constitutes direct or contributory patent infringement. Any patent licenses granted to that entity under the agreement for that contribution or Work then terminate as of the date the litigation is filed. "Work" means products owned or managed by Anthropic, PBC.